**Q: Added Claude's advisor tool. Zero consultations. Cost still went up. Why?**

The tool's definition is part of the prompt. The advisor tool, a beta feature that lets the executor model running your loop consult a frontier model, adds about 1,000 prompt tokens per request, and you pay for them even when the executor never consults.

How much that matters depends on the shape of the task. With prompt caching, a multi-turn agent loop pays for the definition at the cache-read price after the first request, a price that differs by model. The overhead therefore weighs most on short, single-request tasks. If yours are like that, measure the consult rate to see whether you are getting any advice for the extra tokens.